After creating an environment for Claude Managed Agents, a Go program holds an ID of the form `env_...`. That string is handed to a new session directly, with no helper around it, in the `EnvironmentID` field. A readable label for the session is wrapped in `anthropic.String` and goes in `Title`. Together with `Agent`, these fields are set on `anthropic.BetaSessionNewParams`, which `client.Beta.Sessions.New` accepts.

```go
params := anthropic.BetaSessionNewParams{
    Agent:         agentRef,       // anthropic.BetaSessionNewParamsAgentUnion
    EnvironmentID: environment.ID, // plain string, env_...
    Title:         anthropic.String("Auth module review"),
}
session, err := client.Beta.Sessions.New(ctx, params)
```